**Decision guide: does your platform and model support mid-conversation system messages?**

Mid-conversation system messages let you add an operator instruction to a Claude conversation already in progress. Only select models support them, and the list depends on the platform. The feature is eligible for HIPAA readiness and for zero data retention, with restrictions on the latter for Covered Models.

| Family | Claude API and Claude Models on Google Cloud (Anthropic managed) | Amazon Bedrock |
| --- | --- | --- |
| Claude Fable | 5.2, 5.1, 5 | 5.1, 5 |
| Claude Mythos | 5.2, 5.1, 5 | 5.1, 5 |
| Claude Opus | 5.6, 5.5, 5, 4.8 | 5.5, 5, 4.8 |
| Claude Sonnet | 5.6, 5.5 | 5.5 |
| Claude Haiku | 5.5 | 5.5 |
| APIs | Messages API, Managed Agents | Messages API |

**If you need Claude Fable 5.2, Mythos 5.2, Opus 5.6, or Sonnet 5.6,** the Claude API and Anthropic-managed Google Cloud cover all four. Amazon Bedrock omits them. The separately listed Amazon Bedrock (`bedrock-runtime`) platform does include them, through InvokeModel only and not Converse.

**If you build on Managed Agents,** both platforms in the first column support the feature with the same models as their Messages API. The mechanism there is a `system.message` event, which governs the current turn and every later one. The agent's own `system` field is fixed for the duration of a session, so it cannot serve this purpose.

**If your model is unsupported,** migrate to a supported one or use the top-level `system` field of the Messages API.